**I want to map bucket verification failures to friendly messages. What values can `check` take?**

Eleven values are defined for `check`, the field naming the failed check in each `failed_checks` entry of the `storage` control. This is part of Google-managed data controls, the beta Claude API settings for Claude on Google Cloud's Agent Platform.

`label_mismatch`, `location_mismatch`, `encryption`, `versioning`, `bucket_settings`, `lifecycle_rules`, `deletion_policy`, `grant_mismatch`, `kms_key_refused`, `probe_failed`, `project_not_verified`

Anthropic may add values, so give your mapping a fallback for unknown ones. Each entry also has a `message` string that says what failed and, where the end customer can fix it, what to change.